After a round of testing, a QA engineer called Olu has a leftover test conversation in a staging mailbox. He wants his cleanup script to fetch that conversation, check it is the right one, and delete it.

The Zoom Mail API gives each email thread its own address, ending in the thread's identifier `{threadId}`. Two methods act on that address:

```
GET    /emails/mailboxes/{email}/threads/{threadId}   # get_email_thread
DELETE /emails/mailboxes/{email}/threads/{threadId}   # delete_email_thread
```

`GET` retrieves the specified thread through `get_email_thread`. `DELETE` deletes an existing thread through `delete_email_thread`. Olu builds the URL once from the base `https://api.zoom.us/v2` and changes only the method between the two steps. The Zoom plugin's Mail reference in anthropics/knowledge-work-plugins lists deletion separately from `trash_email_thread`, the operation that moves a thread to the TRASH folder.